**Q: What does `make dispatcher` actually launch in the openshell-policy quickstart?**

In the openshell-policy reference in Anthropic's claude-quickstarts repository (`managed-agents/self-hosted-sandboxes/openshell-policy`), `make dispatcher` runs `start.sh` on the host. That script reuses two pieces of the neighboring `../openshell` demo, which runs each Claude Managed Agents session's tools in an NVIDIA OpenShell sandbox: its poller and its `on-work.sh`. It starts them with `ON_WORK_HOOK=dispatcher/hook.sh`, so the policy checks are attached as a hook to the existing demo's scripts. The hook admits or refuses each session and has the sandbox's policy proved against a signed ceiling, the file stating the most network access that kind of agent may ever hold.